**The Compliance API as a prerequisite for EFS workspace changes**

The Compliance API has to be on before two workspace changes are accepted on Claude Platform. While it is off, Anthropic refuses a request to turn on Enterprise Frontier Safeguards (EFS), and it also refuses a request to turn off Anthropic Human Review. A platform that offers EFS to its customers fixes either refusal by turning on the Compliance API and then making the change again.